**Q: I don't have a lawyer. Where does the ip-legal plugin suggest finding one before I send a takedown?**

For non-lawyers, the takedown skill in the ip-legal plugin of anthropics/claude-for-legal gives three routes. The first is the referral service of your jurisdiction's professional regulator: the state bar in the US, the SRA or Bar Standards Board in England & Wales, the Law Society in Scotland, Northern Ireland, Ireland, Canada or Australia, or your jurisdiction's equivalent. In the US there is also the ABA IP section referral roster. Individual creators and small businesses are pointed to law school IP clinics. This guidance appears with the warning that a DMCA takedown is sworn under penalty of perjury and creates §512(f) exposure.